# Worked example: reading the counts of a Claude Code retention sweep

Claude Code v2.1.227 or later emits the OpenTelemetry event `claude_code.retention_sweep` after its cleanup of data older than `cleanupPeriodDays`. Suppose one completed event shows these values:

```text
transcripts_deleted           12
session_files_deleted         31
artifacts_deleted             44
transcripts_exempted_desktop   3
files_retained_fresh         210
files_past_cutoff              2
error_count                    1
```

**12 transcripts deleted.** These are session transcripts, meaning the top-level `~/.claude/projects/*/*.jsonl` files.

**31 session files deleted.** This number covers the transcripts together with per-session companion files, such as sidecars, recordings and tool results.

**44 artifacts deleted.** The total spans all data directories the sweep covers and includes the session files. Read it as "at least 44": some sweeps record an entire removed directory tree as a single item, and a few cleanup passes add nothing to the counter.

**3 transcripts exempted.** They were past the retention period but stayed under the Claude Desktop and Cowork rule. They are excluded from `files_past_cutoff`, and the attribute needs v2.1.248 or later.

**210 files retained.** The sweep inspected these and left them because they are still inside the retention period. Only per-file sweeps count them, so this is a floor too, and a nonzero figure is normal.

**2 past the cutoff.** Expired files that couldn't be deleted land here, for example after a permission error or because a file was held open. So does each stale folder under `skills/synced/` or `plugins/synced/`, whether or not it was moved to the trash. Unless both items are such folders, something outlived the retention period.

**1 error.** `error_count` tallies errors in listing or deleting files. A failed removal of a whole directory is counted there instead, which is why a `files_past_cutoff` of zero wouldn't prove that everything expired is gone.